An administrator named Rosa wrote a guard script that stops Claude Code from touching a deployment folder. On one laptop the script was missing, and a command from Claude's code ran anyway. She wants a broken guard to mean that the call stops.

Her developers use Code Mode, the experimental Claude Code feature in which Claude writes JavaScript that makes tool calls. By default, a call can still run when its `PreToolUse` hook fails in a way other than not finishing. To stop a call from code whenever the hook fails, Rosa should make the guard a `command` or `http` hook and set:

```json
"onFailure": "block"
```

On v2.1.329 or later, this refuses the call both when the hook times out and when it fails another way, such as a missing script. If several settings files contain that hook, she needs to give it the same `onFailure` value in each one.